A response that echoes its request would hand the client any credential that the decider, the process approving requests, had supplied. For that reason the standalone proxy of Anthropic's Sandbox Runtime (srt) never asks the decider about `TRACE` or `TRACK`, on plain HTTP or in a terminated tunnel, and refuses them itself. `TRACK` in practice stops earlier: Node and Bun 1.4 answer `400` without a deny code, as their parser does not know the method, and under Bun 1.3 the connection closes with no answer. A `TRACE` sent to `srt-proxy` gets `405` with deny code `method_refused`.